Synchronous custom tools, meaning those defined with `@beta_tool`, are an exception to cancellation when a session is stopped on a Python SDK worker in self-hosted Claude Managed Agents (beta). The worker normally cancels the session's in-flight tool calls, but it has no way to cancel these. It waits for them instead, for at most 150 seconds in total across all such calls. Any call still unfinished after that receives an error result, and the tool behind it is left running.